**Keeping Claude's code from searching one folder**

Say a project has a `secrets` folder that JavaScript written by Claude in Claude Code's experimental Code Mode shouldn't search. Since the code can search through `Grep` and `Glob`, a path rule on one of those tools looks like the natural choice, but it isn't the rule to use. Put the path in a deny rule on `Read` instead: `Read(./secrets/**)`. Also confirm what `Read` rules cover, so you know how far the restriction reaches.